**`git worktree add` as an alternative to `--worktree`**

The `git worktree add` command creates a worktree, a separate working directory with its own branch, directly through Git. Use it in place of Claude Code's `--worktree` flag when you need a specific existing branch checked out or want the directory outside the repository. To create one on a new branch:

```bash
git worktree add ../project-feature-a -b feature-a
```

To use an existing branch, replace `fix-issue-456` with a branch your repository already has:

```bash
git worktree add ../project-bugfix fix-issue-456
```